**Can the User profiles page serve as a live traffic monitor?**

*We launch Monday and planned to watch customers' requests arrive in the Claude Console as they happen.*

That page lags too much for live monitoring. Its figures refresh about once an hour, and a request can take a few hours to appear, so Monday's first calls may not show up right away.

It suits looking back. For Claude Platform OAuth linked billing (beta), the User profiles page lists three figures for each user profile, **Requests**, **Tokens** and **Your spend**, over the last 28 days. Click a profile to see its usage over the last 7, 28 or 90 days.